**Q: I found anthropics/code-migration-kit-with-claude-code on GitHub. That's just the Code Modernization plugin under another name, right? Or do I have to choose between them?**

They are separate things, and you don't have to choose. The GitHub repository anthropics/code-migration-kit-with-claude-code is a separate public kit of prompts, templates and scripts for large-scale language migrations. The Code Modernization plugin for Claude Code, `code-modernization` in Anthropic's `claude-plugins-official` marketplace, is the guided, command-driven workflow that runs from discovery through plan, build and proof. The plugin's README lists the kit as related and says to use either or both.